Automatic language switching in Zoom RTMS transcripts comes from Language Identification, which is on by default. An integration that wants one particular language out of the 36 supported has to do two things, according to the media-types reference in the partner-built Zoom plugin for Claude: name the requested language and turn identification off. The language goes in `src_language`, and the switch is written `enable_lid: false`.